Grading rubrics and student essays are all that a university's feedback assistant works from. The developer has pasted "do not browse the internet" into its instructions, and she'd rather switch that ability off in configuration while setting one permission rule for the rest of the tools.

Both settings live on the agent toolset in Claude Managed Agents (beta). In the Anthropic Java SDK, `defaultConfig` sets the toolset's default permission policy, and one `addConfig` call per web tool disables `web_fetch` and `web_search`:

```java
// On AgentCreateParams.builder()
.addTool(BetaManagedAgentsAgentToolset20260401Params.builder()
    .defaultConfig(BetaManagedAgentsAgentToolsetDefaultConfigParams.builder()
        .permissionPolicy(BetaManagedAgentsAutoPolicy.builder().build())
        .build())
    .addConfig(BetaManagedAgentsWebFetchToolConfigParams.builder().enabled(false).build())
    .addConfig(BetaManagedAgentsWebSearchToolConfigParams.builder().enabled(false).build())
    .build())
```

Those two tools should be set to `enabled(true)` only when the job as described needs the web. Essay feedback doesn't, and a general-purpose or open-ended job keeps them off too.